Agreement from a working group or the Core Maintainers to sponsor a Model Context Protocol (MCP) Specification Enhancement Proposal (SEP) changes the state of its pull request, which becomes ready for review. Reviewers then discuss the proposal in the comments on the PR. One individual represents the sponsoring group and is the one who gives the SEP its `draft` status. That individual is recorded in the SEP's `Sponsor` header.